Lowering effort on the Claude API changes two things about thinking, Claude's reasoning before an answer: it happens less often, and it runs for less time. Since thinking tokens are billed as output tokens, a lower level reduces what thinking costs. The risk is that hard tasks can lose quality. Developers should run their own prompts at several effort levels and compare the results before choosing one.